**Using Claude with Apple Foundation Models in Swift**

Swift developers working with Apple Foundation Models who want to use Claude have a dedicated Claude Platform library, named Claude for Foundation Models. Among its authentication methods is App Attest, which spares an iOS or macOS app from carrying an API key. Each genuine installation instead receives a workspace-scoped token that can only send messages and count tokens, and the library obtains a new one as each expires after 1 hour. Traffic has to go to the Claude API at `api.anthropic.com`, and neither the Simulator nor hardware lacking a Secure Enclave can attest. Expect possible API changes during the library's beta, which runs on the OS 27 betas.